Account binding in preserved thinking applies to thinking blocks (earlier reasoning that your code resends) from these models:

- Claude Fable 5.2
- Claude Mythos 5.2
- Claude Opus 5.6
- Claude Sonnet 5.6
- Claude Sonnet 5.5
- Claude Haiku 5.5

Their blocks work in the account that produced them or in a linked one. Anywhere else, the API drops them, doesn't bill them and doesn't fail the request over it. The platform determines what counts as your account.